Site foremen dictate daily logs to a construction-reporting assistant. Most days are text only, but the first photo of a cracked slab coincides with the cached conversation being reprocessed. The same thing happens when the app restricts Claude to one tool call at a time for filing the report.

Each event invalidates the messages level of the Claude API prompt cache. Going from no images to images present (or the reverse) does it, and so does changing `disable_parallel_tool_use`. Because the cache hierarchy runs `tools` → `system` → `messages`, the levels before messages are unaffected by these two changes.

Changing thinking parameters always invalidates the messages cache too, and it can reach further: on models that render the thinking configuration ahead of the tools and system prompt, those caches are invalidated as well. Holding `disable_parallel_tool_use` and the thinking settings constant through a conversation removes two of the three causes.